A podcast host who covers digital assets prepares Thursday's episode. He needs to know what the headlines and social posts are saying about crypto, whether the mood is upbeat or gloomy, and which economic events are coming up that he should mention.

Both needs fall within the OKX-Global-ATK-Simple plugin, a Claude marketplace listing with a read-only connector to the OKX crypto exchange. The connector can scan news and X posts, and the scan comes with sentiment scoring, which rates the tone of what is being written. It can also view the macro economic calendar.

The host gets the conversation around the market from the news and X scan, and the schedule of broader economic events from the calendar. He starts by selecting "Add to Claude" on the OKX-Global-ATK-Simple page.